A litigation associate has sat through setup wizards that race ahead while she is still composing a thoughtful reply. The cold-start interview of the `legal-builder-hub` plugin, in Anthropic's claude-for-legal repository, separates its five questions by how much effort they take. Practice area and industry are tap-through questions, answered by picking an option. A question like "what's the thing you do most" needs a real answer.

For a question that needs more than a quick tap, the cold-start-interview skill tells Claude to ask it and say explicitly, "This one needs a typed answer — I'll wait." Claude is not to move to the next question until she responds. If she would rather skip it, the skill has Claude flag the skip in her profile so she can fill it in later with `--redo`.